A biochemist has just finished characterizing a single mutant of her favorite enzyme. The result is tidy but small, and she wonders how to turn this kind of work into something larger.

Intuition Pump #1, "Make It Systematic," fits her case. It is one of the idea-generating prompts in the scientific-problem-selection skill of Anthropic's Bio-Research plugin, and it says: "Take any one-off perturbation or measurement and make it systematic." One example is nearly hers: instead of mutating one enzyme, measure kinetic parameters across an entire enzyme family. Two others apply the same move elsewhere. One CRISPR mutant becomes a genome-wide screen with transcriptomic readout, and imaging one condition becomes high-throughput imaging across thousands of conditions. The question that the skill provides for the user is, "What one-off experiment in your field could become a systematic survey?"